# Worksheet: Values to Fill In When You Copy the `ant apply` Workflow

Copying a GitHub Actions workflow for `ant apply` (`ant` CLI 1.30.0 or later, which syncs Claude API resources from files) leaves placeholders to replace. The job authenticates through Workload Identity Federation, the recommended alternative to a stored API key.

```yaml
environment: agents-prod
env:
  ANTHROPIC_FEDERATION_RULE_ID: fdrl_...
  ANTHROPIC_ORGANIZATION_ID: 00000000-0000-0000-0000-000000000000
  ANTHROPIC_SERVICE_ACCOUNT_ID: svac_...
  ANTHROPIC_IDENTITY_TOKEN_FILE: /tmp/gha-jwt
```

**Line 1: organization.** Open `claude-lock.json`, the lockfile from your first apply, and read the organization and workspace it records. The CI identity must reach those two, since credentials resolving to any other are refused. The organization UUID replaces the zeros.

**Line 2: service account.** Create it before the first run and paste its `svac_...` ID.

**Line 3: federation rule.** Create this ahead of time as well and paste its `fdrl_...` ID. Enable it for one workspace, the recorded one, which spares the token exchange a workspace ID.

**Line 4: subject.** The rule's `subject_prefix` has to match the identity token's `sub` claim. Since the job names an environment, the claim follows `repo:<owner>/<repo>:environment:agents-prod`. A repository `acme/support-bots` gives `repo:acme/support-bots:environment:agents-prod`.

**Line 5: environment protection.** In GitHub, give `agents-prod` required reviewers and restrict it to `main`.

**Line 6: token path.** `/tmp/gha-jwt` is where the job writes its OIDC token, and it can stay as shown.

**Line 7: push access, if needed.** Do your rules block direct pushes to the default branch? Then the updated lockfile can't land, and the next run either duplicates the new resources (scheduled deployments too) or, when the earlier run also updated something, refuses to apply. Add a GitHub App to the ruleset's bypass list and pass its installation token as `token` to `actions/checkout`.